**The Amplitude login for Claude Tag went through fine, but now Claude says Amplitude denied its request. Did I mess up the connector?**

Look in Amplitude first. When Claude Tag connects through **Sign in to Amplitude as Claude**, every request runs with the permissions of the dedicated Amplitude user who signed in, and Amplitude decides what that user may read or change. A successful sign-in followed by a denial points you to two things to check for that user: its role, and its access to the project in question. For instance, confirm that the user was added to the project Claude was asked about, and that its role there covers the requested action.